**Q: I'm about to invite an agency into a channel through Slack Connect, and Claude is already active in it. Anything I should look at first?**

Yes. Once a channel is shared with another company and Claude Tag answers there, treat the channel's instructions, its notes, and the connectors and repositories Claude has there as available to that company. Before sharing:

1. Open the channel's page under **Claude's access > Channels**.
2. Check its bundles, which supply connectors and repositories.
3. Remove the channel from any bundle you don't want used there.
4. Check the channel's memory files.

Run the same checks in the reverse situation, before you turn Claude on in a channel that is already a Slack Connect channel.